**One row in my cost-by-tag output begins with `anthropic:unknown`. Did somebody create that cost code? And if everyone tags diligently, will the untagged row vanish?**

A value that starts with `anthropic:unknown` isn't one of your tag's values, so it shouldn't be read as one of your cost codes.

The untagged cost may also remain. In Usage and Cost Analytics API reports with chat and session tags, some cost has no tag value even for a member who tags all of their work. Plan your chargeback logic for both cases. These reports, which count tagged chats and Claude Code and Cowork sessions along with projects, are in beta for eligible Claude Enterprise organizations.